Recording each security control's state and accepting risks can be done in a single location in Claude Enterprise, with Owners and the Primary Owner going through the review jointly. The mechanism for this is called attestations. It belongs to the security center, the page in Organization settings that Anthropic released in beta on November 5, 2026.